**The diff pane on a Remote Control device**

The diff pane on a device connected through Claude Code Remote Control shows your changes when the session's directory is in a git repository. What it includes depends on the branch. On a branch that split from the repository's default branch and has commits ahead of it, the pane shows the changes since the split, uncommitted edits included. If the repository has a remote named `origin` and you are on the default branch, or on a branch that isn't ahead of it, the pane shows only your uncommitted changes.